**How defensive should my Ruby code be when it grabs the final message to mark tool output for caching?**

Three checks on the message and one on each block. With the beta tool runner in Anthropic's Ruby SDK, tool results for Claude sit in `runner.params[:messages].last` once `runner.next_message` returns. Verify that this entry exists, that its role is `:user`, and that its content is an array. Then touch only the blocks whose type is `:tool_result`:

```ruby
tool_results_message = runner.params[:messages].last

if tool_results_message && tool_results_message[:role] == :user && tool_results_message[:content].is_a?(Array)
  tool_results_message[:content].each do |block|
    if block[:type] == :tool_result
      block[:cache_control] = {type: "ephemeral"}
    end
  end
end
```

Note that the role and type comparisons use symbols. The `cache_control` assignment enables prompt caching on that result.